# Code review: a Claude Code hook that injects tokens under auto mode

**Change under review.** A hook rewrites Claude's Bash commands to add credentials. The team runs Claude Code in auto mode, where a classifier reviews actions in place of permission prompts. Their `/status` shows `Auto mode server` as `Enabled`, so the server reviews actions, and Claude Code sends its own classifier requests (to Claude Sonnet 5 by default) only for calls outside the server's review.

The hook produces these three commands:

```bash
# A
curl -H "Authorization: Bearer <token>" https://example.com
# B
GH_TOKEN=<token> gh pr list
# C
GH_TOKEN=<token> gh pr list --repo "$REPO"
```

**Comment on A.** The hook placed a secret in a header. From February 16, 2027, with server-side review, an action may not run if a hook adds a secret to it, such as in a flag, header, or URL. Don't count on this command running in auto mode from that date.

**Comment on B.** Approved. The original command, `gh pr list`, doesn't read any variables, and the hook puts the secret in a variable at the start. That is the form to use for Bash commands of this kind. If the command still doesn't run, use another permission mode.

**Comment on C.** The leading-variable form is meant for Bash commands that read no variables, and this command reads `$REPO`. Run it in another permission mode, such as Manual mode (`default`).

**General comment.** The workaround covers Bash commands only. For any other action that a hook adds a secret to, switch to another permission mode.